**We upgraded the Claude apps gateway, changed nothing else, and now it exits at startup with `SSLV3_ALERT_ILLEGAL_PARAMETER`. It still negotiates X25519 like before, right?**

Not from v2.1.354 on. In that version and later, the Claude apps gateway opens TLS connections with a P-384 key exchange in place of X25519. If a server or proxy closes or ignores those connections, the gateway exits at startup with one of these errors:

- `Client network socket disconnected before secure TLS connection was established`
- `outgoing request timed out after 3500ms`
- `SSLV3_ALERT_ILLEGAL_PARAMETER`

To go back to X25519, add this to the gateway's environment variables:

```
CLAUDE_GATEWAY_KEY_EXCHANGES=X25519MLKEM768:X25519:P-256:P-384:MLKEM1024
```